The `/product-legal:customize` skill, in the product-legal plugin of Anthropic's anthropics/claude-for-legal repository, accepts either a section name or a description of the desired change as its argument. Its front matter gives the hint like this:

```
argument-hint: "[section name, or describe what you want to change]"
```

The skill's description says to use it when the user says "change my [thing]", "update my profile", "edit my framework", "retune my calibration", or "customize".